Oscar Estrada, Senior AI Creative Technologist at HubSpot, built a dashboard that tracks all the AI video tools his team is piloting. It is a Claude artifact with a JSON file on the back end, which holds an entry for each tool along with the metadata that populates the display. A Claude skill periodically updates the dashboard with new information pulled from notes, meetings and other web sources. Estrada said Claude Cowork's file system access and sub-agents have been key to keeping the JSON file up to date.